# How to build a runner image for the self-hosted Agent Proxy

These steps prepare a Claude Code self-hosted runner image for Kubernetes that trusts the Agent Proxy (public beta) and runs without root.

1. Copy `interception-ca.crt` and `serving-ca.crt`, the proxy's two certificate authority (CA) certificates, next to the runner's Dockerfile. For a proxy on a VM, the CA script left them in `/etc/agent-proxy`. Take nothing else from that folder.
2. Add the CA lines ahead of `ENTRYPOINT` and ahead of any `USER` line.
3. Below the CA lines and still above `ENTRYPOINT`, create the non-root user. Don't install `sudo`.

```dockerfile
COPY interception-ca.crt serving-ca.crt /usr/local/share/ca-certificates/agent-proxy/
RUN cd /usr/local/share/ca-certificates/agent-proxy \
 && ! grep -q 'PRIVATE KEY' ./*.crt \
 && (for f in ./*.crt; do [ "$(grep -o -- '---BEGIN' "$f" | wc -l)" = 1 ] || exit 1; done) \
 && chmod 755 . && chmod 644 ./*.crt \
 && update-ca-certificates \
 && cat ./*.crt > /etc/ssl/agent-proxy-cas.pem \
 && chmod 644 /etc/ssl/agent-proxy-cas.pem
ENV NODE_EXTRA_CA_CERTS=/etc/ssl/agent-proxy-cas.pem \
    SSL_CERT_FILE=/etc/ssl/certs/ca-certificates.crt \
    REQUESTS_CA_BUNDLE=/etc/ssl/certs/ca-certificates.crt

RUN useradd --create-home --uid 1000 --user-group claude \
 && install -d -o claude -g claude /workspace
USER 1000:1000
```

The first `RUN` step stops the build when a `.crt` file holds a private key or more than one certificate. If you have a CA chain, split it into one `.crt` file per certificate and list every file on the `COPY` line.

The image covers only part of the non-root setup. The pod template also needs `automountServiceAccountToken: false`, `runAsNonRoot: true`, the value 1000 for `runAsUser`, `runAsGroup` and `fsGroup`, a `RuntimeDefault` seccomp profile, `allowPrivilegeEscalation: false`, and all capabilities dropped.

When a CA changes later, add the new certificate beside the old one under a different name, for example `serving-ca-new.crt`, and replace the runners that are already running.